**Finding out what a chart setting does**

To adjust how self-hosted Claude Managed Agents is configured on Kubernetes, look in the extracted release archive, where explanations sit as comments beside the Helm values. The stack has two charts, so decide first whether the setting concerns the sandbox side (namespace `cma`) or the server side (namespace `cma-server`). Sandbox settings are commented in `kubernetes/chart/values.yaml`, and server settings in `kubernetes/server/chart/values.yaml`.